**Q: A teammate's Claude Design project has vanished and nobody admits to removing it. Does any API show whether it was deleted?**

The Compliance API does. Its activity feed at `GET /v1/compliance/activities` records the deletion of a Claude Design project as `design_project_deleted`, returned as a `DesignProjectDeleted` object. The deleted project is identified by `design_project_id`, which looks like "design_proj_01HX...", and the activity also has an `actor` field and an optional `created_at`.

Filter for that type and match the ID of the missing project:

```
GET /v1/compliance/activities?activity_types[]=design_project_deleted
```

A page can hold fewer than `limit` activities while `has_more` is `true`, so keep paging until `has_more` is `false`.